**A teammate told me the plugins listing fails unless I send the `ce-plugins` beta header. Still true?**

The header is optional. List Plugins (`GET /v1/organizations/plugins`) in the Claude API, available to Claude Enterprise organizations, accepts `anthropic-beta: ce-plugins-2026-09-01` but doesn't require it, so existing code that sends it keeps being accepted. If you drop the beta header, one rule applies: the request must then include the `anthropic-version` header. This call leaves out the beta header and sends a version instead:

```bash
curl https://api.anthropic.com/v1/organizations/plugins \
    -H 'anthropic-version: 2026-10-21' \
    -H "Authorization: Bearer $ANTHROPIC_API_KEY"
```